**Q: Two flags look alike on `ant` list commands: `--limit` and `--max-items`. Which one caps what I get back?**

`--max-items N` is the cap on total results. The Anthropic CLI (`ant`) auto-paginates list endpoints of the Claude API, meaning that it keeps requesting the next page on its own. Because of that, `--limit` only sets the server page size: a small value produces smaller pages, and `ant` still follows them, so the total stays unbounded. To see no more than three entries, for example:

```sh
ant models list --max-items 3
```

Using `--limit 3` in that command would ask the server for pages of three without stopping after the first page.